**Responding to and closing a Safety Case on Google Cloud**

Responding to a Safety Case on Claude Models on Google Cloud (Anthropic managed) also closes it, so the reply and the closure happen through the same call: `POST /v1/compliance/review/cases/{id}/respond`. Being able to read cases does not authorize this step, since the respond route has a permission of its own. That permission is `complianceReviewCases.update`, found in `roles/claude.admin` and in no other predefined role.